Five to ten competitors are identified for the company being researched, in three groups: direct (same products/markets), indirect (substitute solutions) and emerging (disruptors). The list that the company gives in its own 10-K filing is checked too. For every competitor, the website and any SEC filings, if it is public, are reviewed for key products, positioning and differentiators, and a market share estimate is made when data exists. This is the start of Step 4 (Competitive Intelligence) of company research in the initiating-coverage skill, in Anthropic's GitHub repository anthropics/financial-services.